Stopping anyone else from triggering pairing codes on a Discord bot connected to Claude Code means changing the plugin's access policy:

```
/discord:access policy allowlist
```

Claude is told to propose this proactively once it has listed the allowlist, the user has confirmed that everyone who should reach them is on it, and the policy is still `pairing`. A user who has an empty allowlist and hasn't paired gets different advice: DM the bot to capture their own ID before anything else. Both branches belong to the lockdown conversation in the Discord plugin's `/discord:configure` skill.